**Reads that pass `organization_id`**

Passing `organization_id` on a read in the Claude Enterprise Plugins API does not by itself decide whose rate limit is used. The request counts against the limit of the organization in which the API key was created. For a key that has no organization of its own, the parent organization's limit is the one charged. The read limit is 300 requests per minute per organization.